# Design note: a repository explainer on the Python Agent SDK

**Purpose.** A user supplies a repository, and the service answers questions about it through an Agent SDK session whose working directory is the clone.

**Risk.** An Agent SDK agent can execute code, access files and interact with external services. It has no predetermined code path; it produces its actions from its goals and its context, and the repository's files become part of that context. A README with unusual instructions might therefore be incorporated into the agent's actions in ways we did not plan for. This is prompt injection.

**Decision 1: ignore the repository's configuration.** Sessions start with user-level settings only, which skips the clone's settings, hooks and `.mcp.json` servers.

```python
import asyncio

from claude_agent_sdk import ClaudeAgentOptions, query


async def main():
    async for message in query(
        prompt="What files are here?",
        options=ClaudeAgentOptions(
            cwd="/path/to/untrusted-project",
            # Skip the directory's settings, hooks, and .mcp.json servers
            setting_sources=["user"],
        ),
    ):
        print(message)


asyncio.run(main())
```

The user-level hooks and MCP servers of the account running the service still run inside the clone.

**Decision 2: isolate the process.** Decision 1 does not address the README case. With `setting_sources` at `["user"]`, or even at `[]`, Claude remains able to read the clone's files, act in the directory and be influenced by what the files say. The application therefore runs inside an isolation boundary, which can be a sandbox, a container or a VM.

**Rejected alternative.** Leaving `setting_sources` unset was ruled out because the session could then run commands from the clone at startup, with no trust dialog.